Seventeen tools that share the prefix `BLAW__docket_` make up the tool list of the Bloomberg Law plugin in the Claude marketplace. After the prefix, six names continue with `get`, four with `preview` and four with `execute`. The remaining three are `BLAW__docket_search`, `BLAW__docket_visualize_search_results` and `BLAW__docket_download_entry`. The plugin gives Claude access to court dockets through Bloomberg Law MCP.